A pre-warm call (`max_tokens: 0` on the Claude API) writes a prompt prefix to the cache ahead of real requests, and its value depends on that prefix being both shared and sizable. If the prefix changes per request or per user, no common content exists to write in advance. If it is small, or falls below the minimum size that can be cached, the penalty of a cold write is negligible to begin with. In either case the call can be skipped.